**Invites live at `client.organization.invites` in Python, so I expected groups right beside them. How do I list groups, and will the ones synced from our identity provider be included?**

In the Python SDK, Claude Enterprise groups sit under the beta namespace:

```python
client = anthropic.Anthropic()

groups = client.beta.organization.rbac_groups.list(limit=20)

for group in groups:
    print(f"{group.id}: {group.name} ({group.source_type})")
```

That method calls the Admin API endpoint `GET /v1/organizations/rbac_groups`. The results do include groups managed by your identity provider, which carry the `source_type` value `scim`. Use an Enterprise Admin API key with `read:rbac_groups`; the `read:members` scope is the one for member and invite reads. Group endpoints exist only for Claude Enterprise (claude.ai), not for Claude Console organizations.